Working with a client's Square customers, invoices, orders and subscriptions from Claude draws on a set of tools whose names start with `square_`. The search tools are `square_search_customers`, `square_search_invoices` and `square_search_orders`. Creation uses `square_create_customer` and `square_create_invoice`, while cancellation uses `square_cancel_invoice` and `square_cancel_subscription`. The set is completed by `square_list_subscription_plans`, `square_list_subscriptions` and `square_ar_aging`. Accounting firms get these tools through NumbersGame MCP Square, the Claude marketplace plugin also known as Numbers Game – Square.